**Q: I administer a third-party deployment of Claude Desktop. Is there a place to put company-wide rules for Claude, so I can lock down what it does for every employee?**

There is a place for shared instructions, but it doesn't lock anything down. Claude Desktop v1.37937.0 (2026-08-25) added `organizationInstructions` for third-party (3P) deployments. Its text is appended to Claude's system prompt in Chat, Cowork and Code sessions across the organization, and it can be up to 3,000 characters long. You can deliver it through device management, a local configuration file, or the bootstrap response (the configuration a bootstrap server returns to the app).

Treat these instructions as guidance that the model follows. They are not an enforced control, so don't rely on them as a hard restriction.